**Q: I assumed that a design plugin for Claude would just hand me a flat picture or some HTML. Is that what Moda does?**

No, Moda's listing in the Claude marketplace rules out both. It describes the output as polished, on-brand work "with fully editable text and layers - not flat images or HTML." In the listing's own terms, the Moda plugin gives Claude "a real design canvas" to work on, and it names three uses for that canvas: presentations, sales collateral, and marketing assets. So a slide or an ad made through Moda keeps its words as text and its elements as layers, and both remain open to editing. These descriptions are the listing's claims about the product.